All outbound traffic at Arjun's bank leaves through a corporate egress proxy, and its URL has a password embedded in it. Arjun is configuring Claude Code's self-hosted Agent Proxy, the HTTPS proxy for runners and sessions, to go through it. His draft has the URL typed in with the other settings.

A URL that contains a password should be kept separately. On a VM under systemd, Arjun puts it in a file that only root can read and loads it with `EnvironmentFile=`. Because such a file overrides every `Environment=` line, later changes to the URL must be made in that file. In Kubernetes, he stores the URL in a Secret and has the pod read it with `secretKeyRef`. As with any setting change, the proxy needs a restart or rollout afterward.